**Briefing: how pilot results spread across functions**

A successful pilot creates momentum, but Anthropic's enterprise AI transformation guide for life sciences warns that momentum by itself won't scale adoption. Pilots should therefore be designed to reveal possibilities beyond their immediate scope. The guide calls the effect cross-pollination, in which one team's result prompts another team to imagine its own use, and says it drives organic expansion beyond the initial plan.

The guide gives two illustrations. When drug safety demonstrates adverse-event pattern detection, regulatory affairs envisions preparing submissions faster. When research succeeds with literature synthesis, clinical teams begin to imagine documentation applications.

Literature synthesis is itself one of the recommended first pilots. The guide says scientific knowledge doubles every few years, which makes staying current across hundreds of papers by hand impossible. It describes Claude drawing on PubMed, bioRxiv and proprietary databases to synthesize large bodies of literature into cited, structured insights tied to a specific research question. Risk stays low because the work is assistive and fully reviewable.

For sharing such results, the guide suggests structured cross-functional learning, for example a monthly AI showcase at which pilot teams present. Sessions should feature live demonstrations in scientific or regulatory workflows, before-and-after comparisons of documentation time or analysis speed, and open discussion of validation approaches and safety considerations.

Uptake can be uneven, and the post-mortem held after a pilot ends investigates why some teams embraced the tool and others quietly resisted. It gathers stories of unexpected value, practical friction and invented workarounds, which the guide says often tell more than the metrics do. It also probes system reliability, integration snags, data-quality surprises, and infrastructure needs seen only under real conditions.